**One extra `/32` for clusters with VPC CNI policy enforcement**

Listing only the API endpoint's addresses is not enough for self-hosted Claude Managed Agents when the egress gateway runs on a cluster whose network policy Amazon VPC CNI enforces. Two adjustments apply to `cma-values.yaml` there. Don't change `apiServerPort` from `443`. Also look up the `kubernetes` Service's address, which appears as `CLUSTER-IP` in the output of `kubectl get service kubernetes -n default`. Write that address with a `/32` suffix as a further entry of `egress.gateway.apiServerCIDRs`.